**Troubleshooting Security posture alerts from the Compliance API Activity Feed**

These entries apply to rules in a security information and event management (SIEM) system that read `org_security_control_attestation_updated` activities from the Claude Platform Compliance API.

**An accepted-risk alert fired, but no person accepted anything.** Check whether the rule excludes `system_actor`. When an attestation changes automatically, for instance by ending (`lapsed`), its `status` is kept. A match on `accepted_risk` or `control_failed` alone therefore catches automatic changes too. The rule that prompts a second reviewer should read:

```sql
type == "org_security_control_attestation_updated"
AND status == "accepted_risk"
AND actor.type != "system_actor"
```

**A `lapsed` activity appeared although the end date has not passed.** The end date (`review_date`) is not the cause. The action `lapsed` says that the control's check result or its current value is no longer the one the attestation was saved on. Review the control named in the activity, and keep in mind that the activity can come late. This query finds such activities:

```sql
type == "org_security_control_attestation_updated"
AND action == "lapsed"
```

**A rule alerts because an expected activity never showed up.** Rewrite it to trigger on a stored activity. What you have not stored may be delayed, or the Activity Feed may not record that kind of change at all.

**A test of the allowlist rule shows nothing yet.** Both the attestation and its clearing can take a while to reach the Activity Feed. The test needs a person who can attest but is not on your list of attestation managers, and a control that has no attestation and whose result nobody depends on. Clear the attestation afterward, because it can change the control's result while it stands.